Replaying an agent's decisions for an audit, and supporting regulatory requirements for algorithmic explainability, both call for a record of the whole path from input to output. In Anthropic's Zero Trust guide for AI agents, that record holds the reasoning steps the agent took, the outputs its tools returned and the context it retrieved, which together form a complete decision history. The guide terms this a full provenance chain and reserves it for the Advanced tier of traceability.